**How to Work on Go Code in Claude Code with Go LSP (gopls)**

The Go LSP (gopls) plugin connects Claude Code to gopls, the official Go language server. Using it takes three steps.

**Step 1: Install the plugin.** Automatic activation depends on the plugin being installed, so installation comes first.

**Step 2: Work with Go files.** With the plugin in place, the language server activates automatically for `.go` files.

**Step 3: Ask Claude in plain language.** The plugin's marketplace listing offers two examples of requests. The first asks about a function:

```
find all references to this function
```

The second asks for a change to a struct:

```
refactor this struct
```

According to the listing, Claude relies on gopls for this work in four ways: understanding the Go codebase, navigating between definitions and references, identifying issues and suggesting refactorings.

**Features behind the requests.** Six key features are listed for the plugin. Find references corresponds to the first sample request above, and jump-to-definition covers the other half of navigating between definitions and references. The remaining four are comprehensive autocompletion, static code analysis, vulnerability checking and modernization suggestions. The two sample requests are illustrations of Go code tasks, and they touch only part of this feature list.